# Exercise: Find Four Faults in a Claude Tool Result Request

In the Claude Messages API, Claude asks for a tool call with a `tool_use` block, and the caller answers with a `tool_result` block in a follow-up request. Suppose `claude-opus-5-6` was asked about the weather in Paris and replied with the text "Let me check the weather." plus a `tool_use` block whose `id` is `toolu_abc123`. A developer drafted this cURL follow-up:

```bash
curl https://api.anthropic.com/v1/messages \
  -H "Content-Type: application/json" \
  -H "x-api-key: $ANTHROPIC_API_KEY" \
  -d '{
    "model": "claude-opus-5-6",
    "max_tokens": 16000,
    "messages": [
      {"role": "user", "content": "What is the weather in Paris?"},
      {"role": "user", "content": [
        {"type": "tool_result", "tool_use_id": "get_weather", "content": "72°F and sunny"}
      ]}
    ]
  }'
```

## Answers

1. **A header is missing.** Tool use takes the same three headers as a basic message request, and the draft lacks `anthropic-version: 2026-10-21`.
2. **The `tools` array is gone.** The follow-up request sends the `get_weather` definition again.
3. **Claude's turn was dropped.** The assistant message is replayed between the question and the result:

```json
{"role": "assistant", "content": [
  {"type": "text", "text": "Let me check the weather."},
  {"type": "tool_use", "id": "toolu_abc123", "name": "get_weather", "input": {"location": "Paris"}}
]}
```

4. **`tool_use_id` holds the wrong value.** It takes the call's `id`, which is `toolu_abc123`, and the draft used the tool's name.

## What the draft got right

The URL and the other two headers are correct. The `tool_result` block sits in the `content` array of a `user` message, which is its proper place once the `assistant` message holding `tool_use` comes directly before it. A plain string such as `"72°F and sunny"` is also a valid `content` value for the result.